# Decision Guide: What Went Wrong in an scvi-tools Batch Integration?

The troubleshooting guide of the scvi-tools skill, part of the Bio-Research plugin in Anthropic's anthropics/knowledge-work-plugins repository, separates three integration failures. Pick the branch that matches the symptom. In the code, `adata` is the AnnData object, `sc` is scanpy and `np` is NumPy.

**If the batches don't mix,** suspect too few shared features, strong biological differences or technical issues. Check gene overlap between batches, then select more highly variable genes (HVGs), train longer, or increase the latent dimensions.

```python
sc.pp.highly_variable_genes(adata, n_top_genes=4000, batch_key="batch")
model.train(max_epochs=400)
model = scvi.model.SCVI(adata, n_latent=50)
```

**If biological signal has been lost,** the model removed too much variation, which the guide calls over-correction. Use scANVI with cell type labels, starting from the scVI model `scvi_model`, or reduce capacity to `n_latent=10`. A third option is to register the batch column as a categorical covariate, which the guide describes as less aggressive than `batch_key`.

```python
scvi.model.SCANVI.from_scvi_model(scvi_model, labels_key="cell_type")

scvi.model.SCVI.setup_anndata(
    adata,
    layer="counts",
    categorical_covariate_keys=["batch"]
)
```

**If one batch dominates the clusters,** the listed causes are unbalanced batch sizes or incomplete integration. Look at the batch distribution, draw a random sample without replacement from every batch at the size of the smallest one, and concatenate the samples.

```python
print(adata.obs['batch'].value_counts())
balanced = []
min_size = adata.obs['batch'].value_counts().min()
for batch in adata.obs['batch'].unique():
    batch_data = adata[adata.obs['batch'] == batch]
    balanced.append(batch_data[np.random.choice(len(batch_data), min_size, replace=False)])
adata_balanced = sc.concat(balanced)
```